**`get_completion`: reading the text block of a Claude API response**

`get_completion` is the Python helper in the Claude Cookbook PDF notebook that calls `claude-sonnet-5-5` (the value of `MODEL_NAME`) and returns the answer text. It avoids reading `content[0]`, since a Claude API response can start with a thinking block. Instead it walks `response.content` and returns the text of the first block whose `type` is `"text"`.

```python
def get_completion(client, messages):
    response = client.messages.create(model=MODEL_NAME, max_tokens=4096, messages=messages)
    return next(block.text for block in response.content if block.type == "text")
```